**I report on the same campaign every week. How do I avoid setting everything up in Cowork again each time?**

Create a Claude Cowork project from the campaign's working folder, which is the folder on your machine that holds the platform exports, the campaign brief and last period's recap deck. The project keeps three things attached: the data sources, the instructions, and the scheduled runs. For a campaign whose files live in `Campaigns / Spring-Launch / performance`, you would make the project from that folder. This step is recommended when you'll report on the campaign every week. The weekly run itself is set up by typing `/schedule` in the prompt or opening Scheduled in the Cowork sidebar.